As someone installing rather than publishing a Claude Code plugin, you have two steps when a zip archive's digest differs from the `sha256` pinned in its marketplace (catalog) entry. Start by running `/plugin marketplace update <name>` in a session to pick up any corrected entry, and try the install again. A mismatch that survives the refresh should go to the marketplace owner, who can tell you which file was pinned before you install. This advice applies to the error `Plugin archive integrity check failed`.